The core loop of skill-creator, a skill in Anthropic's claude-plugins-official GitHub repository, starts with figuring out what the new skill is about. Claude then drafts or edits the skill, runs claude-with-access-to-the-skill on test prompts, and evaluates the outputs together with the user. The stopping rule is written as "Repeat until you and the user are satisfied", where "you" is Claude. Once that point is reached, Claude packages the final skill and returns it to the user.